The `matter-update` skill in the claude-for-legal litigation-legal plugin asks the user to classify each logged event by type. It offers seven categories: Procedural, Discovery, Substantive, Strategy, Risk re-assessment, Stakeholder and Administrative. If an event on a litigation matter fits none of the seven, the skill allows a freeform event type instead.